**Which IAM role does my reporting job need to read Claude usage and cost?**

*I run a nightly job against Claude Models on Google Cloud (Anthropic managed) that collects usage and cost numbers. It only reads data, so surely any of the predefined Claude roles is enough?*

Among the predefined roles, the job needs `roles/claude.admin`. Claude Models on Google Cloud (Anthropic managed) has three predefined IAM roles, and `roles/claude.admin` is the only one of them that allows usage and cost calls. The other two predefined roles don't permit those calls, even when the job only reads numbers.

The same restriction covers the Safety Cases API, which is in beta. If you later extend the job to call it, `roles/claude.admin` is again the single predefined role that allows the request.